**Worked example: gateway image, certificate authority, and server upgrade**

An operator of self-hosted Claude Managed Agents on Kubernetes is installing `cma-egress`, the egress gateway for sandboxes. Argo CD manages the cluster, so the operator disables automated sync, which could otherwise undo the work and restart stopped components. Sync stays off until everything runs and Argo CD's source matches the deployment.

Commands run from the top directory of the installed release's archive, with OpenSSL 3.0 or later and the deployment's `REGISTRY`, `TAG`, and `PLATFORM` variables. The image comes first, followed by a P-384 certificate authority and a random gateway key.

```bash
docker buildx build --platform "$PLATFORM" -f kubernetes/egress/Dockerfile -t "$REGISTRY/cma-egress:$TAG" --push .
(umask 077 && openssl req -x509 -newkey ec -pkeyopt ec_paramgen_curve:P-384 -pkeyopt ec_param_enc:named_curve -nodes -days 825 \
  -subj "/CN=cma-server egress gateway" \
  -addext "basicConstraints=critical,CA:TRUE,pathlen:0" \
  -addext "keyUsage=critical,keyCertSign,cRLSign" \
  -addext "subjectKeyIdentifier=hash" \
  -keyout egress-ca.key -out egress-ca.crt)
kubectl -n cma create secret tls cma-egress-ca --cert=egress-ca.crt --key=egress-ca.key
kubectl -n cma-server create configmap cma-egress-ca --from-file=ca.crt=egress-ca.crt
GATEWAY_KEY=$(openssl rand -hex 32)
printf %s "$GATEWAY_KEY" | kubectl -n cma create secret generic cma-egress-gateway-key --from-file=gateway-key=/dev/stdin
printf %s "$GATEWAY_KEY" | kubectl -n cma-server create secret generic cma-egress-gateway-key --from-file=gateway-key=/dev/stdin
unset GATEWAY_KEY
```

The operator now deletes `egress-ca.key`, because its holder could pose as any website to the sandboxes, and notes that the certificate lasts 825 days.

This environment has never run a session, so no old sandboxes need removal. Using the `CLUSTER-IP` column of `kubectl get svc -A` to see the Service range, the operator picks an unused IPv4 address in it and edits `cma-server-values.yaml`:

```yaml
egressGateway:
  enabled: true
  proxyAddress: 34.118.224.53:3128
server:
  config:
    egress:
      allowed_hostnames:
        - api.github.com
```

The port in `proxyAddress` is 3128. An existing `server` block would be merged with these lines. The change is applied with:

```bash
helm upgrade cma-server kubernetes/server/chart --namespace cma-server -f cma-server-values.yaml --wait
```

The sandboxes' side, configured in `cma-values.yaml`, is the step that remains.